`POST /v1/organizations/apps/projects/claude_proj_.../tags` is the beta Admin API call that sets a project's tags for Claude project tags on Enterprise plans. It takes a beta header and a JSON body that maps tag names to values:

```
POST /v1/organizations/apps/projects/claude_proj_.../tags
anthropic-beta: ce-project-tags-2026-10-09

{"tags": {"cost_code": "CC-1042"}}
```

The path uses the project's `claude_proj_` ID, which is not the ID that appears in the project's URL. Paths and names may change during the beta.